**Case study: a documentation fix on the Claude Code team**

When Anthropic announced Claude Ship on November 23, 2026, it described how its own Claude Code team uses the product, which reviews pull requests, fixes them, and decides what is ready to merge under a team's policy. The team said Claude writes most of its code, and that Claude Ship came from wanting the steps after a pull request to keep the same pace, at a time when many developers build with agents.

**The problem.** A customer was confused because the Analytics API documentation implied that an Admin key could pull Pro and Team usage.

**What happened.**

1. A product manager asked Claude Tag whether a fix was in flight, and Claude Tag opened one.
2. Code Review, the reviewing component of Claude Ship, found nothing blocking.
3. A docs reviewer signed off.
4. Claude Approvals, the agent that applies the team's approval policy, passed.
5. The fix merged that same evening.

**What the team drew from it.** The Claude Code team runs Claude Ship on many of its own pull requests and named, as one of the biggest changes, who is able to act on customer feedback. A product manager can now read the feedback, discuss ideas and tradeoffs with Claude Tag, have it open a pull request, and move on while Claude Ship handles review, fixes, and the approval decision.

**Team-wide figures.** Anthropic also reported that from June to September the team's merged pull requests more than doubled while the share reverted fell by more than 40%. It noted that on this team Claude's review is one layer of a broader process.